**Clearing "Claude Tag is unavailable because Routines aren't enabled"**

To get Claude working again in Slack after this reply, an admin opens **Organization settings > Capabilities** and looks for the setting that the reply calls Routines, which is labeled **Scheduled tasks** there. If it's off, turning it on and mentioning Claude once more tests the fix, and an ordinary answer confirms it. Three outcomes call for the account team: the switch was on all along, it can't be changed, or turning it on leaves the reply in place.